The `configs` map controls which member tools (individual desktop actions) of the Claude API's computer toolset are available. It is optional: without it, all 17 members of `computer_toolset_20260801` are enabled, and `zoom` is one of them. To turn a member off, key the map by that member's name:

```json
{"type": "computer_toolset_20260801", "configs": {"zoom": {"enabled": false}}}
```

This entry disables `zoom` and leaves the remaining members on.